**What's the lesson breakdown for AI Fluency for educators?**

The Claude Academy course has two parts with 2 lessons each, four lessons in all. The first part, "Introduction and AI Fluency Framework," gives a summary of Delegation, Description, Discernment, and Diligence applied to student contexts. Those four are the 4Ds of the AI Fluency Framework. The second part, "AI Fluency applications for educators," applies the 4D framework to course design and learning materials. In other words, two lessons review the framework, and two lessons put it to work on the courses and materials you develop.